On Claude Opus 5, `thinking: ['type' => 'adaptive']` and no `thinking:` argument at all produce the same result in the Anthropic PHP SDK: adaptive thinking, in which the model decides when and how much to think. Thinking is on by default for this model. Claude Opus 4.8 and Claude Opus 4.7 behave otherwise, and an omitted `thinking:` gives no thinking on them.

```php
$message = $client->messages->create(
    model: $model, // Claude Opus 5: adaptive thinking; Opus 4.8 or 4.7: no thinking
    maxTokens: 16000,
    messages: [['role' => 'user', 'content' => 'Solve: 27 * 453']],
);
```